A security engineer named Hana already inspects individual shell commands that Claude Code runs. Now her developers use Code Mode, an experimental feature in which Claude writes a piece of JavaScript that makes tool calls, and she wants her scanner to see the whole script before it executes, not just the commands it spawns.

Claude Code supports this with a `PreToolUse` hook, a check that runs before a tool call. In Code Mode, the tool that runs the JavaScript is named `REPL`. Hana writes a `PreToolUse` hook whose matcher is `REPL`, and inside the hook she reads the JavaScript from `tool_input.code`. Her existing hooks under names such as `Bash` keep covering the individual calls, while the new `REPL` hook examines the code itself.